# Four Successful Calls: A Novelist's Character Notes in Claude Memory

Suppose a writing app sends requests to `claude-opus-5-6` with the Claude API memory tool (`{"type": "memory_20250818", "name": "memory"}`). The tool is client-side: each JSON object below is an illustrative `tool_use` input, and the app's handler runs it and replies in a `tool_result`. The replies shown are the recommended strings.

**Starting a file.** `create` takes `path` and `file_text`.

```json
{"command": "create", "path": "/memories/cast.txt", "file_text": "Mara: pilot, age 34\nIvo: mechanic (provisional)\n"}
```

Reply: `File created successfully at: /memories/cast.txt`

**Adding a heading.** `insert` puts `insert_text` after line `insert_line`. The value `0` means the start of the file, while `1` would have placed the text between Mara and Ivo.

```json
{"command": "insert", "path": "/memories/cast.txt", "insert_line": 0, "insert_text": "Book one cast\n"}
```

Reply: `The file /memories/cast.txt has been edited.`

**Removing a phrase.** `str_replace` normally swaps `old_str` for `new_str`. Here the optional `new_str` is absent, so the matched text is deleted and nothing takes its place.

```json
{"command": "str_replace", "path": "/memories/cast.txt", "old_str": " (provisional)"}
```

The reply begins with `The memory file has been edited.` and continues with a line-numbered snippet of the result:

```text
     1	Book one cast
     2	Mara: pilot, age 34
     3	Ivo: mechanic
```

**Renaming.** `rename` uses `old_path` and `new_path`, not `path`, and it renames or moves directories as well as files.

```json
{"command": "rename", "old_path": "/memories/cast.txt", "new_path": "/memories/book1_cast.txt"}
```

Reply: `Successfully renamed /memories/cast.txt to /memories/book1_cast.txt`

One rename must be refused: any call whose `old_path` is `/memories` itself. The tool description tells Claude that it cannot rename the memory root.